The Message Batches API and message threads each have specific rules when combined with Resumable Messages. Resumable Messages is the Claude API beta, enabled with the header `resumption-2026-10-08`, in which a paused response can return a token in `stop_details.resumption` so that the turn can be resumed. Knowing the general resume flow is not enough for these two combinations. A developer who enables resumption on batch requests, or inside a message thread, should follow the rules written for that feature.